# Review of a self-hosted Claude Tag deployment plan

The plan under review runs Claude Tag (Claude in Slack) in a self-hosted environment, where sessions execute on runners inside the company's network. It proposes four things.

**"Run all sessions in one shared container to save resources."**
Change this. Give each session its own container. Sessions that share a container or a disk can read and change each other's local copies of transcripts and memory, and that includes memory from private channels and group DMs. Separate containers that share a disk have the same problem.

**"Add connectors now and decide on a proxy later."**
The order is wrong for anyone who expects the connectors to work. In a self-hosted environment, Claude can use the connectors an admin adds only through a self-hosted Agent Proxy, the network layer between a session and external hosts.

**"Use federated connections for the data tools."**
This can't be done here. Federated connections need an Anthropic-hosted environment.

**"Leave generated reports in the sandbox and collect them weekly."**
Sandboxes aren't storage. Claude Tag's sandboxes are ephemeral and there is one per Slack thread. A quiet thread's sandbox is released, and the next reply builds a fresh one. Files that existed only inside the sandbox don't persist across that rebuild, while the thread, its visible work, branches, pull requests and Slack posts do. Revise the plan so that Claude is asked to push each report to a branch or post it in the thread.